**Enforced controls in the feedback-loop play**

The feedback-loop play in Anthropic's AI-native SDLC playbook gives Claude a way to check its own work, such as tests, a build or a screenshot diff, before an engineer sees it. Its governance section lists two enforced controls. The first is verification before a task is reported done. The second is a block that stops the agent from editing test files during a fix. Where an organization wants these guaranteed, the playbook implements both as hooks, which are guardrails that allow or block an action as Claude works.